Oleg has two working Python pieces for testing a Claude prompt on Amazon Bedrock: one generates an answer and another has an AI model rate it. He copies text between them in a notebook and keeps losing track of which rating belongs to which task.

Claude Academy's Claude with Amazon Bedrock course joins the two in `run_test_case`:

```python
def run_test_case(test_case):
    output = run_prompt(test_case)

    # Get model evaluation
    model_grade = grade_by_model(test_case, output)
    score = model_grade["score"]
    reasoning = model_grade["reasoning"]

    return {
        "output": output,
        "test_case": test_case,
        "score": score,
        "reasoning": reasoning
    }
```

Here `run_prompt` produces the output for a test case, and `grade_by_model` is the model grader, a function that makes an additional API request to evaluate that output and returns parsed JSON. The function reads `model_grade["score"]` and `model_grade["reasoning"]`, then returns a dict with four keys: "output", "test_case", "score" and "reasoning". Each rating now stays attached to its task and answer.